**I found an old Claude API key with no linked account. Who does it act as, and is it fine to copy that setup for my new app?**

What you found is a workspace key, a legacy type of Developer API key. It acts as no one. It works only in the workspace it was created in, and it stops working when that workspace is archived.

Don't repeat the pattern for the new app. New integrations should use a personal key or a service account key. Both are tied to an identity, so they don't outlive the person or service account that owns them. A workspace key has no owner of that kind.